**I finished `client.rb` from the MCP tutorial. What's the command to start it?**

Use `bundle exec ruby client.rb` followed by the path to your server script. The Ruby client from the Model Context Protocol (MCP) "Build an MCP client" tutorial (docs version 2026-07-28) runs against any MCP server this way, and the path you give depends on the server's language:

```bash
bundle exec ruby client.rb path/to/server.rb # ruby server
bundle exec ruby client.rb path/to/server.py # python server
bundle exec ruby client.rb path/to/build/index.js # node server
```

The script must be a `.rb`, `.py` or `.js` file. Once started, the client connects to the server, lists its tools and opens an interactive chat with Claude. The chat requires `ANTHROPIC_API_KEY` to be set, for example in your `.env` file.